**The consultation counter stays at zero**

A developer running a game-balancing agent counts how often it asks a second model for guidance. Her metric tallies tool calls and outgoing messages on the session's event stream, and it reports none even though consultations occur.

In Claude Managed Agents (beta), consulting the advisor, the model that the primary thread turns to mid-turn, produces no `agent.tool_use` events. No `agent.thread_message_sent` event shows on the session's stream either. The platform composes the consultation input, so the agent sends nothing.

Other events do mark a consultation. She can count `session.thread_created` events whose `agent_name` is `anthropic.advisor`, or `agent.thread_message_received` events with that name in `from_agent_name`. If she lists the advisor thread's own events, the advice appears there as `agent.thread_message_sent`. Amazon Bedrock doesn't support advisor models.